A `curl` call to `uploads.example.com` that Claude runs in a Claude Tag channel is refused when a block entry matches it, and passes when an allow entry matches it instead. Both kinds are domain entries, rules in a Claude Tag Bundle that name hosts. The component that the request travels through is Claude Tag's network layer, called Agent Proxy. The API for editing the entries is a beta limited to Claude Enterprise organizations.